Three agents share the work in a film-festival programming tool: a lead, a reviews researcher that it calls, and a summarizer that the researcher calls. The lead limits fetched text to 50000 tokens and the researcher to 10000, while the summarizer sets nothing. The developer needs to know which limit the summarizer gets.

In a multiagent Claude Managed Agents session, the `web_fetch` setting `max_content_tokens` (a cap on fetched text entering context) and the `web_search` setting `user_location` are not combined across agents. A thread uses one value chosen by fallback: the agent's own, then its caller's, then that of the coordinator, which is the lead agent.

The summarizer gets 10000 from its caller. If it set 30000 itself, 30000 would apply, since the smaller number does not automatically win. Domain lists work differently: allow-lists intersect and block-lists union. `max_content_tokens` does not cap binary content such as PDFs.